**Q: I'm new to TRES Finance. Our holdings dropped in value since the last update, and I can't tell whether prices fell or tokens left. Which report helps?**

Look at Balance Trends, which compares the current balance snapshot with the previous data collection cycle. Price impact analysis, meaning isolating price movement from quantity movement, is one of the uses listed for it in the catalog of the `tres-report-advisor` skill in the TRES Finance plugin for Claude Code. The report carries both an Amount Change (T) column in tokens and a Fiat Value Change ($) column in dollars. The catalog names three other uses: anomaly detection (spotting unexpected changes), daily monitoring, and board reporting with a built-in comparison.